Six authentication types in the Compliance API Activity Feed are copied from the parent organization's record to linked organizations. `sso_login_succeeded`, `magic_link_login_succeeded`, `social_login_succeeded`, and `user_logged_out` go to the member's organizations. `sso_login_failed` and `magic_link_login_failed`, the failed sign-in types, go to the organizations of the member with that email address. A key restricted to one organization reads the copies made for it, and activities from before December 2026 have no copies.